Claude 5 and later models, along with Claude Mythos Preview, have thinking on by default, so requests to them through the OpenAI SDK compatibility layer omit the `thinking` field. The layer's response leaves out the thinking itself; summarized thinking can be returned by the native Claude API. This Python call to Claude Opus 5.6 thinks with no extra setting:

```python
import os

from openai import OpenAI

client = OpenAI(
    api_key=os.environ.get("ANTHROPIC_API_KEY"),
    base_url="https://api.anthropic.com/v1/",
)

response = client.chat.completions.create(
    model="claude-opus-5-6",
    messages=[{"role": "user", "content": "Plan a three-stop delivery route."}],
)
```